Every upload script at an online furniture retailer encrypts objects with the company's general-purpose KMS key. A developer plans to reuse one of those scripts to post the team's answer to a review case raised on its Claude shopping assistant.

The script needs adjusting first. In an Enterprise Frontier Safeguards (EFS) customer-held bucket on Claude Platform, review responses go under `review-responses/` and must use the bucket's default encryption. Anthropic cannot read a response encrypted under a different KMS key, so the developer removes the setting that selects the company's other key.

The person or role doing the upload needs three permissions in its own IAM policy: `s3:PutObject` on `review-responses/*`, and both `kms:GenerateDataKey` and `kms:Decrypt` on the key that the Terraform setup file created for the bucket.